A developer testing a trip-planning assistant wants any accidental rewrite of chat history to fail loudly, so `prefix_mismatch_behavior` is set to `"error"`. One test moves the chat from Claude Fable 5.1 to an older model that cannot read Fable 5.1 reasoning, and also alters an early message. The request returns 200 and the test wrongly passes.

Preserved thinking on the Claude API applies two checks in order. The model check comes first and asks whether the current model can read each replayed `thinking` block. The prefix check follows and asks whether the conversation before the block is unchanged. An unreadable block is dropped at the first step and never prefix-judged, so a request that switches down and edits reports only `model_binding_mismatch`, even in `"error"` mode.

That result says nothing about whether the history is intact. The test needs to continue to a Claude Fable 5.1 turn, where the edit is judged.